**Group spend limits and membership changes in Claude Enterprise**

A group spend limit in Claude Enterprise is a per-user monthly limit assigned to a group, and it tracks the group's membership automatically. Users inherit the limit as soon as they join the group and lose it as soon as they leave. This behavior is relevant only for organizations on usage-based billing, the only ones where group spend limits apply.